# Worked Example: Recording Rates at Onboarding Step 10 in Claude for Manufacturing

Suppose a plant is setting up the Claude for Manufacturing plugin in Cowork. The plugin offers two ways to supply a commercial rate, governed by `shared/secret-config.md`: an `MFG_*` environment variable, which wins when set, and a confirmed rate in the `## Plant rates` file. Cowork users have only the file, which step 10 of onboarding writes after the plant has seen the rate and said yes.

**Margin rules.** The plant states a general margin, one customer exception and a prototype margin. These fit the JSON shape of `MFG_MARGIN_RULES`, which has a `default` plus `by_customer` and `by_job_type` overrides, each a fraction of price:

```json
{"default":0.32,"by_customer":{"EXAMPLE-AEROSPACE":0.28},"by_job_type":{"prototype":0.45}}
```

Had the plant stated a rule outside this shape, it would be recorded as said and added to the gaps list, onboarding's list of what is still missing. It would not be forced into the JSON.

**Approval.** The figures are shown back once, in the step 10 approval draft, which gives the plant a chance to spot a typo. Later confirmations name the rate without its value. Cost-basis sheets, internal margin lines and priced downtime may display it. Customer-facing artifacts, the readable setup summary, the config profile page, the gaps list, sample data and logs may not.

**An unknown labor rate.** The person answering does not know this number, so it enters the rates file as a placeholder with its assumption:

```markdown
- **Labor rate:** placeholder 62.00/hr - assumed from the FY25 budget, not confirmed
```

The `quote-build` skill prices on it and labels each affected line "placeholder rate — not confirmed". The gaps list names the placeholder and omits its value. Once the real figure arrives, the rate becomes confirmed and the placeholder marker drops.